A tutor who codes on weekends wrote a function that strips words like "calculate" and "please" from students' questions before sending them to Wolfram Alpha. Keeping the word list current has become a chore.

When Wolfram Alpha is defined as a tool, Claude writes the query itself. The Claude Cookbook recipe of April 3, 2024 on the Wolfram Alpha LLM API (Anthropic Python SDK, model set to `claude-haiku-5-5`) gives the `wolfram_alpha` tool one required string parameter:

```python
"input_schema": {
    "type": "object",
    "properties": {
        "search_query": {
            "type": "string",
            "description": "The query to send to the Wolfram Alpha API.",
        }
    },
    "required": ["search_query"],
},
```

In the recipe's example runs, Claude filled `search_query` in two ways. It shortened "Calculate the square root of 1764." to "square root of 1764", and it passed "What is the distance between Earth and Mars?" through word for word.